**Our finance-minded infra lead wants a lifecycle rule on the bucket Anthropic writes to. It won't block uploads, so it's harmless, right?**

Not for Anthropic's daily check. A customer-owned storage bucket can fail that check while writes continue to succeed, because a changed setting also counts as a failure, and an added lifecycle rule is one such setting.

If the rule goes in on a bucket the check covers (one a workspace uses for Sealed Safety Data, or one in `draining` status), the failed check shows up as `status.healthy` being `false` in the Claude Admin API. An endpoint subscribed to `external_storage.failed` (organization webhooks, beta) would usually hear about it around 15 minutes after the check.

The same logic helps in diagnosis: when objects still arrive but the bucket is unhealthy, look for a setting that changed.